**Which exceptions should I catch around `rename_session()`? Python Agent SDK, and the titles come from a text box.**

Catch two. `rename_session()` raises `ValueError` when `session_id` is not a valid UUID or when `title` is empty. The title has to be non-empty after whitespace is stripped, so a text box holding only spaces triggers the `ValueError` as well. It raises `FileNotFoundError` when the session cannot be found.

```python
from claude_agent_sdk import rename_session

try:
    rename_session("550e8400-e29b-41d4-a716-446655440000", "   ")
except ValueError:
    print("Invalid session UUID or empty title")
except FileNotFoundError:
    print("Session not found")
```

Here the UUID is well formed and the title is only whitespace, which is the empty-title case that `ValueError` covers.